**Q: I stitched several Kling 3 Pro segments together in QuickDesign and the voice changes from one to the next. Why does that happen?**

The QuickDesign skill for `@quickdesign/cli` lists this as a known gotcha. Kling 3 Pro has no `audio_urls` continuity, so every segment generates a fresh voice instead of carrying one over from an earlier segment. The skill calls multi-segment Kling video "voice-incoherent" unless an external pipeline is used, one that combines TTS (text-to-speech) with lipsync.

If the project is a spoken-script or talking-avatar video, the skill says always to start with Seedance 2.0 R2V (reference-to-video) instead. It also has a separate reference file on the topic, `references/voice-continuity.md`, which covers voice continuity strategies.